**Telling a delegating agent when a job is too big for its subagents**

An agent on Claude Managed Agents (beta) that splits work among subagents will sometimes face hundreds of documents, a volume that a subagent roster handles less well than a workflow run does. Such an agent should therefore have two additions. One is a sentence in its `system` prompt stating when a run should begin. The other is the feature itself, dynamic workflows, set inside the `multiagent` block:

```python
"workflows": {"type": "enabled"}
```